**I assumed the only way to change something Claude made was to type another prompt. Is that so?**

No, prompting is just one option. A Claude artifact, which is any deck, doc, design, or dashboard that Claude makes for you, can be changed in several ways. You can edit it yourself on the canvas. You can edit it on your phone. You can leave a comment for Claude on the artifact. And you can still ask for the change in the conversation, as you expected. Anthropic's Artifacts page groups these options under the heading "Edit your way."